Proactive legal operations and more strategic impact are what GC AI's roadmap means in practice, according to the company's Co-founder and CEO, Cecilia Ziniti. She named two points of focus for that roadmap: "making the legal function operate at the speed of the business" and "driving more agency across all a company's legal needs." Her remarks appear in the Claude customer case study on GC AI, whose platform serves in-house legal teams and uses Claude within its legal workflows.